**Does generating the enrollment link also create the user profile?**

*I pictured the customer opening the Verification Portal link and a profile appearing on our Claude Platform account afterward.*

It runs the other way. The user profile has to exist first, because the enrollment link is created for a specific profile ID.

The profile also has a job apart from enrollment. Your platform sends its ID on every request made for that end customer. With the ID, Anthropic can distinguish that customer's traffic from your own and from the traffic of your other customers, so a restriction or a ban can be applied to one user profile. Create the profile, attach its ID to that customer's requests, and request the link when a customer needs it.